**Summarize from here and Summarize up to here in Claude Code**

**Summarize from here** and **Summarize up to here** are the two summarize actions in the Claude Code rewind menu, which `/rewind` opens. The first compresses the conversation from the selected prompt forward into a summary, which frees context window space. The second compresses everything before the selected prompt and leaves the later messages intact. Whichever you choose, a **Summarized conversation** marker stands in the conversation where the compressed messages used to be.